A tool called `search_activities` appears in the Claude marketplace on claude.com as the only entry in one plugin's Tools list. The plugin it belongs to is GetYourGuide, the tours and activities plugin that can be added to Claude. Counting the tools on GetYourGuide's marketplace page therefore gives a total of one.